**Q: So when the Claude Security plugin's Early Reachability Audit can't finish tracing a path, that path gets left out of the counts?**

A: Yes. An item whose trace cannot be completed is unproven: it is excluded from every claim and count, and listed separately with what blocked the trace. This belongs to step 3 of the audit, which is stage 2 of the attack-surface-analysis skill in Anthropic's plugin for Claude Code. Step 3 traces forward from each entry point, and it forbids asserting reachability from file names, docs or configuration intent. The actual code path from the entry point has to be traced, and that trace has to be recorded.